**Response schedule (supplier-quote-request skill)**

The response schedule is part of what the bid-comparability reference of Claude for Manufacturing's supplier-quote-request skill says a quote request should mandate. It has three elements: a due date for the response, who to send the response to and how, and a named contact for technical questions. The contact comes with a note that answers given to one bidder will be shared with all, which the reference calls both fair and the thing that stops a scope drift nobody sees.